`runner.params` exposes the current request parameters of the Claude TypeScript SDK's tool runner (beta), and `setMessagesParams()` replaces them. Inside the loop, a call to `setMessagesParams()` or `pushMessages()` signals that you're managing state yourself. The runner drops that iteration's assistant message and tool result, then sends the next request with your state.

```typescript
const current = runner.params.max_tokens;
runner.setMessagesParams((params) => ({ ...params, max_tokens: current * 2 }));
```